Building or reviewing upcoming catalysts across the coverage universe is the job assigned to the `catalyst-calendar` skill in Anthropic's GitHub repository anthropics/financial-services. A slash command in the repository's equity-research plugin instructs Claude to load that skill for this work. That command is `catalysts`, defined in `plugins/vertical-plugins/equity-research/commands/catalysts.md`, and loading the skill is the first instruction in its body.